Cacheable content worth marking in Claude's prompt caching has two qualities: it is stable, and it gets reused. System instructions, background information, large contexts and frequent tool definitions all fit. Size is a further condition. The portion being cached has to contain at least the minimum number of tokens, and that minimum depends on the model and the platform, so validate it for the combination your application uses.